An old reporting script has landed on Kwame's desk with a Datadog credential that nobody remembers creating. He wants to find out whose it is and then see who else has an account.

The Datadog REST API answers the first question with `GET /api/v2/current_user`, which shows who the application key belongs to. The application key is the value sent in the `DD-APPLICATION-KEY` header, and it inherits the role of the user who created it.

For the wider picture, the endpoint reference in the `datadog-api` skill of Anthropic's claude-tag-plugins repository lists `GET /api/v2/users`. It lists users and takes `page[size]`, `page[number]`, `sort`, `filter` and `filter[status]`. The bracketed parameters need `curl -g` or percent-encoding. To fetch a single person, Kwame calls `GET /api/v2/users/{id}`.

```
GET /api/v2/current_user
GET /api/v2/users
GET /api/v2/users/{id}
```